Month-end is the hardest week for Nkechi, an account director whose clients want results in different forms. One asks for a polished document, another for a view that stays current, and a third for a link without another company's branding. Her own boss wants totals for the whole agency.

The `client-reporting` component of OG Ads Manager, a plugin in the Claude marketplace, produces marketing reports with Opus Growth. Its listing names four kinds: a designed PDF across all connected platforms, a live Looker Studio (Data Studio) dashboard, a shareable white-label Google Ads page and agency roll-ups.

Nkechi can give the first client the PDF and the second the Looker Studio dashboard. The third can get the white-label page, which is described as a Google Ads page, so it suits that platform's results. The agency roll-ups answer her boss's request.